To continue a Claude Code conversation stored on a Linux or macOS SSH host, an Amazon Bedrock user opens **Code** in Claude Desktop 6.28899.6 or later and begins a new session on that host, choosing the folder where the earlier session ran. No message should be sent yet. The user types `/resume`, chooses **Trust workspace** if a prompt appears, picks the saved session, and then sends a message. Whichever model and effort level were selected at the moment of typing the command apply to the resumed session.